A surveying firm's agent converts coordinate files from one format to another. Its developer is about to list a few outside hosts and permit package installs "to be safe," though the conversion needs neither.

Network settings in Claude Managed Agents belong to the environment. With the C# SDK, they go in the `Config` property of the beta method `client.Beta.Environments.Create`: a `BetaCloudConfigParams` whose `Networking` is a `BetaLimitedNetworkParams`. Three options exist for opening things up, `AllowedHosts`, `AllowPackageManagers` and `AllowMcpServers`, and each should stay unset unless the job requires it. For this task, the empty constructor is the right choice:

```csharp
using Anthropic.Models.Beta.Environments;

var environment = await client.Beta.Environments.Create(new()
{
    Name = "coordinate-converter-env",
    Config = new BetaCloudConfigParams { Networking = new BetaLimitedNetworkParams() },
});
```

A different job that really depended on a package manager would set `AllowPackageManagers` and leave the other two alone. The stored `environment.ID` is later passed when sessions are created.